Anthropic's guide "Claude for the financial industry" describes the work that financial services teams tend to bring to Claude first. It has three traits: it is output-heavy, meaning spreadsheets, presentations and documents; it follows a standard shape; and a senior person reviews it before it ships. As an example of the division of labor, the guide has Claude take on the drafting so reviewers can focus on the work that requires judgment.